The count behind `limits.max_streams_per_session` covers one session together with its threads, and it's kept for each server in a self-hosted Claude Managed Agents deployment. By default, clients can have `64` event streams open within that scope. At the limit, an attempt to open another returns a `429` error. A value of `0` means no limit, and the environment variable for the setting is `CMA_LIMITS__MAX_STREAMS_PER_SESSION`.